**We have a `read:members` key for reporting on Claude Enterprise. That'll do if someone loses a laptop and we need to sign them out, right?**

It handles the email lookup only. For the Admin API's sign-out endpoint (in beta), you want a key with both `write:members` and `read:members`, and the time to create it is now, before a device goes missing.

If the loss happens with no such key in place, there is a manual route. An owner can open the Members page of claude.ai organization settings and choose **Sign out everywhere**, which replaces the lookup and the sign-out request. The identity provider sign-out still comes first. One exception applies: owners can't use that action on their own account. They end their own sessions from their account settings in claude.ai.